Maurice Rochau, Senior Product Manager at Grafana Labs, said that Grafana's AI evolution progressed in stages. It started with traditional methods to forecast and detect outliers, then moved rapidly to generative AI that provided auto-summaries for incidents or explained flame graphs. "These tasks were mostly single prompt, single action, single outcome," he said. According to Anthropic's case study on Grafana, the team then recognized that observability challenges needed solutions able to combine context with prompts, execute multiple actions and drive various outcomes simultaneously.